The maker of a tutoring app for Zoom wants to read the extra, custom details recorded for a user and show them on a profile screen. She sees two similarly named permissions and asks whether the longer one unlocks more calls.

Both lead to the same call. The Zoom plugin for Claude, kept in anthropics/knowledge-work-plugins, includes a reference of Zoom's classic OAuth scopes, the named permissions an app requests. Under its Marketplace category it lists `marketplace_custom_fields:read` and `marketplace_custom_fields:read:admin`. Each carries the description "Read custom field values", and each is associated with a single API, Get user's custom field values.

Her profile screen calls that API, and either scope lists it. The admin variant adds no further API to the list, and neither scope lists an API for changing a value.